An IT technician supports a makerspace where members bring Mac, Linux and Windows laptops, and she wonders how one script can find the right board among every serial connection on each machine. The answer is the Detect stage of the m5-onboard skill in Anthropic's cwc-makers plugin. Its script, `detect.py`, lists the serial ports and keeps only those whose USB vendor ID matches a known interface: the USB-UART bridge chips CH9102 (`0x1A86`), Silabs CP210x (`0x10C4`) and FTDI (`0x0403`), or the ESP32-S3's native USB-JTAG interface (`0x303A`). It then probes with esptool to confirm which chip is attached. Port names vary by operating system: `/dev/cu.usbmodem*` on macOS, `/dev/ttyACM*` or `ttyUSB*` on Linux, and `COMx` on Windows. The pyserial library abstracts those differences, so the same script runs on all three.